A seed supplier's crop-advice chat has become expensive, and its developer calculates that moving to a cheaper Claude model would save more than anything else. He plans to do that first.

Claude API cost optimization uses two separate orderings. Ranking levers (individual cost-cutting changes) by expected savings decides which ones make the list and where the eval budget goes. The sequence of application is different: free wins first, then effort and budgets, then the model. Free wins such as prompt caching and input trimming cut cost without lowering quality, while later levers change what the model can do. The swap therefore keeps its top rank and its share of eval runs, but ships last.

One exception applies: a project with an eval that runs a cost hillclimb loop explores model and effort combinations early, because the eval can reveal that a stronger model at lower effort is cheaper.